**Reading a deal and its company in the Small Business plugin**

To tell which company a deal belongs to, a skill in Anthropic's Small Business plugin reads `.name` from the `Account_Name` lookup in Zoho CRM, follows `AccountId` → `Account.Name` in Salesforce, or takes the associated company in HubSpot. The deal's own details use different names too. Zoho CRM has `Deal_Name`, `Stage`, `Amount` and `Closing_Date`, and HubSpot has `dealname`, `dealstage`, `amount` and `closedate`. Salesforce holds deals in the `Opportunity` object, with `Name`, `StageName`, `Amount`, `CloseDate`, `NextStep` and `IsClosed`. All of this is set out in the field mapping of `crm-of-record.md`.